"We will enroll patients from participating clinics" is all that a first-time investigator has written about finding volunteers for her device trial, and her mentor calls it too thin. A checklist appears in Section 5.5, "Strategies for Recruitment and Retention," of the NIH/FDA protocol template in Anthropic's Clinical Trial Protocol skill for Claude Code. It suggests considering these details, either in Section 5.5 or in the manual of procedures (MOP):

- the anticipated accrual rate
- the anticipated number of sites and participants to be enrolled from the U.S. and outside the U.S.
- where participants come from, such as an inpatient hospital setting, outpatient clinics, a student health service or the general public
- recruitment venues
- how potential participants will be identified and approached

Working through the list turns her single sentence into a plan that says how fast, where and by what route people will be enrolled.